**Resumable Messages: two trade-offs to plan for**

Resumable Messages (Claude API beta, header `resumption-2026-10-08`) let a long turn pause and continue in later requests, with two considerations. The first is cost: each resuming request counts the turn's earlier output as input. The second is coverage: some requests, such as those with a strict tool or an output format, pause at fewer points, so they can stop with no resumption token. An application should account for the added input and have a path for responses that end without a token.